**I'm new to this. Could someone show me a working curl command for grabbing a Plugin version from the Claude API?**

Here is a call to the Get Plugin Version endpoint:

```bash
curl https://api.anthropic.com/v1/organizations/plugins/$PLUGIN_ID/versions/$VERSION \
    -H 'anthropic-version: 2026-10-21' \
    -H "Authorization: Bearer $ANTHROPIC_API_KEY"
```

Set `PLUGIN_ID` to the `plugin_`-prefixed ID and `VERSION` to a `pluginver_`-prefixed ID or `latest`. The key goes in the `Authorization` header as a bearer token. Use an Admin API key with `read:plugins` or `read:org_audit`, or a Compliance Access Key with `read:compliance_org_data` while the Compliance API is enabled. A key without its own organization must also pass the `organization_id` query parameter. Only Claude Enterprise organizations without HIPAA readiness enabled can use the Plugins API.